**Is the members response a bare array?**

*Question:* My parser expects the Claude API's compliance group members call to return a plain JSON array of people. Is that the right shape?

*Answer:* No, the array is wrapped in an object. A response from List Compliance Group Members (`GET /v1/compliance/groups/{group_id}/members`) has three top-level fields. `data` is the array of group member objects. `has_more` is a boolean that says whether more records exist beyond the current result set. `next_page` is a string or null, and it holds the token for retrieving the next page. A 200 response looks like this:

```json
{
  "data": [
    {
      "created_at": "2025-03-12T18:22:41.123456Z",
      "email": "jane.doe@example.com",
      "updated_at": "2025-03-14T09:05:17.456789Z",
      "user_id": "user_01WxYzAbCdEfGhJkMnPqRsTu"
    }
  ],
  "has_more": true,
  "next_page": "cGFnZV90b2tlbl9leGFtcGxlXzE3MzQ1Njc4OTA="
}
```

Point your parser at `data` for the members.